On-demand compaction can be reached through Anthropic's own API and through several cloud platforms, in beta on each. The feature returns a conversation summary when an application sends the `compaction` parameter with the beta value `compact-2026-09-04`. Its platforms are the Claude API, Claude Platform on AWS, Amazon Bedrock, Microsoft Foundry, and Claude Models on Google Cloud, where both the Anthropic managed and the Google managed forms are covered.